# Troubleshooting: a long response stopped and there is no usable token

**Symptom.** You enabled Resumable Messages on the Claude API (beta header `resumption-2026-10-08`) so that a long turn could continue in a later request, but you have no resumption token that works.

**Check the model.** Claude Opus 4.8 and Claude 5 and later models support the feature on the Claude API. Older models don't reject the request, which can hide the cause. They are able to pause only right after a server tool call or result. On a cloud platform, confirm support separately, because fewer models might be covered there.

**Check the request.** Some requests can pause at fewer points than others, including those that use a strict tool or an output format. They can stop without returning a token.

**Check the token's age.** A token is good for 24 hours and then expires.

**Recover what you can.** If the final response ended partway through a block, `content` omits that block and might hold nothing at all. Look in `incomplete_content`, or in the block's stream events, for the partial output. You may show it unless `stop_reason` is `refusal`.

**Prepare for next time.** For any turn you plan to resume later, save the request, the complete blocks, the last token and, if one exists, the newest `container` ID. Save incomplete text as well, since you may need to continue without a token.